**Q: Are there a few fast tests I can run to see whether my Zoom video integration in Unity basically works?**

Three quick probes appear in the Video SDK Unity 5-Minute Preflight Runbook, a file in the partner-built Zoom plugin in Anthropic's knowledge-work-plugins repository. The first is that token issuance and the join flow succeed once end-to-end. The second is that audio and video publish-subscribe operations, meaning sending your own media and receiving other participants' media, complete with the expected callbacks. The third is that leaving and rejoining works without leaked listener or stream state. The runbook intends these probes for Zoom Video SDK projects in Unity, to be run before deep debugging.